# Counting a body that names a billed organization

Nobody is billed for counting tokens with the Claude API, and for that reason a count needs no user profile. A developer may still have a request body prepared for `/v1/messages` that declares which organization pays for it. That declaration can stay in place when the same body goes to the beta `POST /v1/messages/count_tokens` endpoint, which takes the field and otherwise disregards it. The field in question is `billing_policy`.